**I'm writing one generic "unset this value" helper for Claude Platform user profiles. Which sentinel do I send, `null` or an empty string?**

A single helper won't cover both cases, because the update endpoint, `POST /v1/user_profiles/{id}`, treats the two objects differently.

For `metadata`, the empty string is the delete signal: `{"trial_cohort": ""}` removes that key. Any other key you send has its stored value overwritten, and keys absent from the request stay untouched.

For `external_user_details`, you can't clear a value. A field you send replaces what is stored, and `null` gets a `400` back. Have the helper support removal for `metadata` keys only, and offer "replace with a new value" for `external_user_details` fields.